Zocks handles four pieces of a financial advisor's routine work: it preps the advisor, takes detailed notes, updates the firm's systems, and drafts the follow-up. Zocks claims that the admin work disappears as a result "across the whole firm, not just for early adopters." It frames the outcome as making every advisor as productive as the firm's best one.